Sofia's travel chatbot forgets the city a user mentioned one message earlier, because each call to the Python `query()` function starts a new conversation by default. For a back-and-forth chat, the Claude Agent SDK for Python provides the `ClaudeSDKClient` class, which holds one conversation session across many exchanges. It mirrors in Python what the TypeScript SDK's `query()` function does internally: creating a client object that can carry a conversation forward.

The constructor is `ClaudeSDKClient(options: ClaudeAgentOptions | None = None, transport: Transport | None = None)`, so both arguments are optional. Every other method is async.

```python
import asyncio
from claude_agent_sdk import ClaudeSDKClient


async def main():
    async with ClaudeSDKClient() as client:
        await client.query("What's the capital of France?")
        async for message in client.receive_response():
            print(message)

        await client.query("What's the population of that city?")
        async for message in client.receive_response():
            print(message)


asyncio.run(main())
```